`bypassPermissions` mode in Claude Code can't be started or allowed as root or under `sudo` on Linux and macOS. Attempting it produces this message:

```text
--dangerously-skip-permissions cannot be used with root/sudo privileges for security reasons
```

Start Claude Code again as a non-root user. To run autonomously in a container, use the dev container configuration, which runs Claude Code as a non-root user.